Attaching a document to a user message in C# code for the Claude API starts with picking a source class. Two are named for PDFs (`UrlPdfSource` and `Base64PdfSource`), and the other three are `FileDocumentSource`, `PlainTextSource` and `ContentBlockSource`. Together the five make up a union called `DocumentBlockParamSource`. Whichever one is chosen gets assigned to `Source` on a `DocumentBlockParam`, which is the block placed in the message content.

```csharp
new UserMessageParam {
    Content = new List<ContentBlockParam> {
        new DocumentBlockParam { Source = new Base64PdfSource { Data = base64String } },
        new TextBlockParam { Text = "List the main findings" },
    },
}
```